A session that seems to be gone from the Claude API has usually been looked up from the wrong workspace. The same holds for agents and files. Visibility follows the credential: the API shows a caller only what belongs to the workspace of the login token in use, so a resource made under workspace A will not appear while the token points at workspace B. In the Anthropic CLI, each interactive `ant auth login` token covers a single organization and no more than one workspace. Compare the active workspace with the one that created the resource:

```sh
ant auth status
```